# Textbook Passage: The Non-Beta Message Types and Their Beta Twin

Tool use in the official Anthropic SDK for C# runs through the Messages API. A developer can work with the message types directly or use `BetaToolRunner`, a beta helper that carries out tool execution loops automatically. Working directly on the non-beta endpoint requires knowing one namespace well: `Anthropic.Models.Messages`.

Its contents fall into a few groups:

- **Request setup:** `MessageCreateParams`, `Model` and `Speed`.
- **Conversation turns:** `UserMessageParam` and `AssistantMessageParam`.
- **Content:** `ContentBlock` and `TextBlock`.
- **Tools:** the `Tool*` definition classes, `ToolUseBlock` and `ToolResultBlockParam`.

All of these are non-beta request and response types, and they pair with calls made on `client.Messages.*`. The SDK has a second path, `client.Beta.Messages.*`, which draws its types from `Anthropic.Models.Beta.Messages` instead.

One name deserves particular care. `MessageCreateParams` is defined twice, once in each namespace, and neither class has a `Beta` prefix to tell them apart. The client path settles the choice:

| Call being made | Class to construct |
|---|---|
| `client.Messages.*` | `Anthropic.Models.Messages.MessageCreateParams` |
| `client.Beta.Messages.*` | `Anthropic.Models.Beta.Messages.MessageCreateParams` |

As an exercise, consider a C# file whose only message import is the line below.

```csharp
using Anthropic.Models.Messages;
```

An unqualified `MessageCreateParams` in that file is the non-beta class, so it belongs in a `client.Messages.*` call. A `client.Beta.Messages.*` call in the same file needs the class from `Anthropic.Models.Beta.Messages`.